**Q: I have the ID of an earlier conversation from the Claude Agent SDK's V2 sessions. How do I get back into it instead of starting fresh? I'm using TypeScript.**

Call `unstable_v2_resumeSession`, which is part of the V2 Session API (`unstable_v2_*`). It takes the session ID first and an options object second:

```typescript
await using session = unstable_v2_resumeSession(sessionId, { model: 'sonnet' });
```

The shape is close to `unstable_v2_createSession({ model: 'sonnet' })`, which starts a new session. The difference is the extra `sessionId` argument that identifies the existing session. To watch session persistence in action, run `npm install` in the hello-world-v2 example of the anthropics/claude-agent-sdk-demos repository and then `npx tsx v2-examples.ts resume`.